**Q: My team may move our Claude workload to Google Cloud. There seem to be two flavors there. Do we lose prompt caching on either?**

Both keep it. Prompt caching, which cuts cost and latency by reusing a cached prompt prefix, has stable status on Claude Models on Google Cloud in the Anthropic managed variant and in the Google managed variant. If you're weighing other hosts as well, the feature is also stable on Amazon Bedrock, Amazon Bedrock (bedrock-runtime), Claude Platform on AWS and Microsoft Foundry, in addition to the Claude API itself. That is seven listed platforms, all with the same stable status.